**Q: What does Claude Cowork hand back from a bank reconciliation? Just a list of mismatches, or something I can post?**

You get more than a list. Claude's response shows the reconciliation logic, the specific discrepancies it found, and correctly formatted journal entries ready for your review. In a sample January 2024 checking account reconciliation with 147 transactions, 128 matched existing categories, 13 needed new categorization, and 6 had discrepancies requiring journal entries. The flagged items included an unrecorded $35.00 bank fee, $12.45 of missing interest income, and a $234.00 duplicate payment. The correcting entries balanced and used the IDs from the user's chart of accounts. Review the entries before you export them.